**Move to project** on a local session in the desktop app copies part of that session into a Claude Code project thread (Projects are in public beta). It copies your messages, including anything you pasted, Claude's replies, and details such as the session's title, folder path, remote host, and tool names. Files you attached can move too, apart from code and text files in the session's folder. The app also sends the repository's address and any remote host name to Anthropic when you open the menu and when you move the session.